Rosa runs a small landscaping business in Ohio and keeps her books in QuickBooks. She already uses Claude to draft customer emails, and she wonders whether it can also help with the bookkeeping that piles up each month: unsorted transactions, accounts that need checking, and supplier bills.

Anthropic announced in the Claude changelog that Intuit QuickBooks in Claude is now available. It is a plugin for the Claude product, meaning something that a user adds to Claude, and the changelog describes it as "a plugin for categorizing transactions, reconciling accounts, and managing bills in QuickBooks." Those three jobs match the chores on Rosa's list. To get it, she goes to Plugins in Claude, searches for QuickBooks, selects Intuit QuickBooks, and clicks Add. The plugin is offered on all plans in the US, on web and desktop.